Tomás is winding down a prototype of a plant-identification helper and wants its Claude traces to stop flowing into the company's shared dashboard. The organization admins are busy. He holds the developer role in the organization and the Workspace Admin role in the prototype's workspace.

That pair of roles can be enough. Traces flow through a telemetry destination, which tells the Claude API where to send OpenTelemetry spans. When the destination's **Workspaces** option is **Selected**, meaning a chosen list, a user with both roles can add their workspace to it or remove it. On the Claude Console's OpenTelemetry settings page, Tomás sets the **Workspace** filter to his workspace and opens the **More actions** menu in the destination's row.

Claude Platform on AWS works differently: its Console has no Workspace Admin role, and the IAM policy determines who can add or remove a workspace.